Marcus keeps an Admin API key in his team's secrets vault and plans to reuse it in a cleanup job that takes old automation accounts out of workspaces at his media company. That credential will not work for this step.

The Claude API's Remove Workspace From Service Account endpoint, `DELETE /v1/organizations/service_accounts/{service_account_id}/workspaces/{workspace_id}`, does not accept Admin API keys. It requires an OAuth access token carrying the `org:admin` scope. Marcus can get one by running `ant auth login --scope org:admin`, or through a workload identity federation rule. The token then goes in the `Authorization` header as a bearer value:

```
Authorization: Bearer <org:admin OAuth access token>
```

His cleanup job therefore needs this OAuth token in place of the Admin API key before it can remove a service account from a workspace.